An admin on a Claude Enterprise plan who wants members to build spreadsheets with Claude has to switch the capability on under Organization settings > Artifacts, because it stays off until then. On a Team plan no such step is needed, since it starts enabled. The capability is the Claude Sheets beta, which Anthropic announced on November 10, 2026 for every paid plan across web, desktop and mobile.